**When Anthropic disables the Claude Code plugin eval command server-side**

Anthropic can turn off `claude plugin eval` from its servers, and while it is off, nothing done on the local computer restores it. A plugin author who hits this state should upgrade Claude Code with `claude update`, wait, and retry later from a new session. Claude Code reports the condition with the words "plugin eval is currently unavailable", which differs from the "early access" message shown by builds that predate general availability.

```bash
claude update
```